EFS offboarding, the process by which a platform on Claude Platform ends Enterprise Frontier Safeguards for one customer, offers two routes for clearing the eligibility mark from that customer's user profile. The platform can remove the mark and leave the profile in place, or it can delete the profile, which takes the mark away as well. Whichever route it picks, the customer's traffic has to be moved off EFS. The exception is a customer who will be served with zero data retention (ZDR), whose mark is kept.